# Worked example: `EUNKNOWN` on a managed Windows laptop

Priya runs Claude Code v2.1.257, installed through npm, on a Windows laptop that her IT team manages. She types `/background` to start a background session and sees:

```text
Couldn't reach the background service (spawn background service: EUNKNOWN: unknown error, uv_spawn) — run 'claude daemon status'
```

The background service is the process that hosts background sessions. Some accounts see `daemon` in its place in this message, and `claude --bg` can produce the same error.

**Step 1: interpret the code.** `EUNKNOWN` means Windows declined to start a program and gave an error code with no standard name. A software restriction policy, such as Group Policy or AppLocker, is the usual trigger.

**Step 2: rule out an update.** If `npm install -g @anthropic-ai/claude-code` had been replacing the binary, a retry after the install finished would succeed. No install is running, and her retry fails the same way.

**Step 3: rule out PowerShell.** Priya knows PowerShell is blocked on her laptop and suspects it. Claude Code does launch the service through PowerShell 7 when installed, or Windows PowerShell 5.1 otherwise, so that the service survives a closed terminal. When neither can run, though, her version starts the service directly. A PowerShell-only block doesn't explain the error.

**Step 4: ask the right question.** On v2.1.212 or later with no npm install running, the question for the Windows administrator is whether a restriction policy blocks the Claude Code executable. In her case it does, and the administrator lifts the block.

**Step 5: a leftover symptom.** Sessions now start, but the service stops whenever she closes the terminal. That shows Claude Code started it without PowerShell. Installing PowerShell 7, or having the administrator unblock PowerShell, lets the service outlive the terminal.